**Onboarding note for a new backend engineer: where our Claude API version comes from**

Welcome to the team. Before you touch the service that calls Claude, you should know about a setting that you won't find written in the call itself. Here is a typical request made with the Anthropic Python SDK, the `anthropic` package:

```python
from anthropic import Anthropic

client = Anthropic()

message = client.messages.create(
    max_tokens=1024,
    messages=[{"role": "user", "content": "Hello, Claude"}],
    model="claude-opus-5-6",
)
```

Nothing in those lines names an API version, yet the request has one. The Claude API handles every request under some API version, an identifier written as a date, such as `2026-10-21`. An unversioned call does not exist.

The SDK supplies the version. Each major version of the package (the first number in a release such as 2.0.0) is tied to the API version that was current when that major version came out. Two of our services that run the same major version of `anthropic` therefore use the same API version, even when their minor versions differ.

This tells you what an upgrade can do. A minor upgrade keeps us on the API version we already use, and installing a new major version of the SDK is how we move to a newer one. For `2026-10-21`, the threshold is release 2.0.0, the first one to use it. If a ticket asks you to put a Python service on `2026-10-21`, read it as a request to bring `anthropic` up to major version 2, and follow Anthropic's guide "Migrating to API version 2026-10-21" for the steps.